# Migration guide: an EFS bucket with fixed role names

Enterprise Frontier Safeguards (EFS) is in beta. Its customer-owned storage holds a workspace's Sealed Safety Data in an Amazon S3 bucket that you own, and a suitable bucket can also receive Transcripts and Safety Cases. A bucket whose IAM roles carry fixed names, for example `anthropic-efs-ingest`, cannot receive those two kinds of file. Anthropic refuses it under **Safety Case and Transcript storage**, and saving a second time gives the same outcome.

**Before you act.** On Claude Platform on AWS, ask your Anthropic account team before doing anything else. On any platform, don't try to upgrade the existing bucket by running the setup file against it.

**The move.**

1. Change to a new bucket. The **Connect storage** dialog in the Claude Console provides the setup file.
2. Read the role names in that file before you run it. If they are fixed names, leave the file unrun and contact your Anthropic account team.
3. In the workspace's settings, pick the new bucket under **Sealed Safety Data storage** and also under **Safety Case and Transcript storage**.
4. Save only after both selections are made.

**If you aren't ready to move.** On Claude Platform, a workspace can be saved with **Sealed Safety Data storage** alone. Open the workspace's **Data retention** page and choose **Not copied to your storage** under **Safety Case and Transcript storage**. That option isn't always on the page, and when it is missing, the account team is the next step.

On Claude Platform, role names that start with `anthropic-efs-<RoleDigest>-` mark a bucket that can receive Transcripts and Safety Cases.